An engineer at a hotel-booking startup has a refactoring agent on Claude Opus 5.5 that misses some hard tickets. His idea is to let it ask a second model for guidance. Claude Platform calls this an advisor setup: the executor model does the work and consults the advisor model along the way.

Anthropic measured one such pairing on its internal agentic-coding benchmark of 370 repository tasks. A Claude Opus 5.5 executor at `high` effort, advised by Claude Fable 5.1, scored 90.1% and cost $2.92 USD per attempt. Claude Opus 5.5 alone at `medium`, its default effort, scored 86.6% for $0.84 USD. The pairing therefore bought 3.5 points for about 3.5 times the spend. The engineer's decision is whether his missed tickets justify that price, which he can check by running both configurations on his own backlog.